**Questions and Answers on Openings in the `content-creation` Skill**

*When does the skill apply?*
The `content-creation` skill in Anthropic's marketing plugin is meant for any marketing writing. Its description also names four specific needs: channel-specific formatting, SEO-optimized copy (written for search engines), headline options and calls to action. The metadata block at the top of its file, called frontmatter, includes the line `user-invocable: false`.

*How should a blog post begin?*
A hook comes first, and the skill lists four kinds: a question, a statistic, a bold claim or a relatable scenario. The introduction also tells readers what the post will cover and contains the primary keyword.

*What follows the blog introduction?*
Body sections follow, each under a descriptive H2 subheading, with H3 headings for subsections. A section develops a single core idea and backs it with evidence, examples or data.

*Is a social media hook different?*
It occupies the first line of the post and takes the form of a question, bold statement or number. After it come 2-4 concise points or a short narrative, a call to action asking the reader to comment, click, share or tag, and 3-5 relevant hashtags, depending on the platform.

*What does the skill say about Twitter/X?*
It asks for strong opening words in posts that are concise and punchy. Longer narratives go into threads, and the writer should engage with replies.

*And LinkedIn?*
The recommended voice is professional but human, set out with paragraph breaks. In the skill's view, personal stories and lessons perform well there, and 1,300 characters is the sweet spot before "see more".